Dmitri's colleague told him to click **Start session** whenever Claude proposes extra work, but his copy of the Claude Desktop Code tab shows no button with that name. What he sees in the chat is a card titled **Suggested task**.

He is on the earlier layout of the Code tab, where suggestions work through that card. Its main button has a label such as **Send to cloud** or **Start with worktree**, and clicking it runs the suggested work in the place the label names.

Other choices sit behind the caret next to the main button. Dmitri wants Claude to handle this particular fix in the session he has open, so he clicks the caret and selects **Do it here**. The **Start session** button his colleague mentioned belongs to the current layout.